A configuration-management engineer generates Claude Code settings from a template and already has the company start-up script and its options as a list. She would rather keep that list than join it with spaces and worry about quoting.

Claude Code supports this for both `CLAUDE_CODE_PROCESS_WRAPPER` (v2.1.208 or later, ignored on Windows) and the `processWrapper` setting (v2.1.210 or later). A value whose first character is `[` is read as a JSON string array, for example `["/opt/corp/launcher", "--profile", "cc"]`. In a settings file, the array goes inside a JSON string, with its inner quotes escaped:

```json
{
  "processWrapper": "[\"/opt/corp/launcher\", \"--profile\", \"cc\"]"
}
```

She can place this in `~/.claude/settings.json` or managed settings; Claude Code never reads the `processWrapper` key from project or local settings files.